# Claude Model IDs and Bedrock Model IDs in Claude Cookbooks: A Comparison

The CLAUDE.md file of the Claude Cookbooks repository (anthropics/claude-cookbooks) tells contributors to use current Claude models and to check platform.claude.com/docs for the latest versions. It gives two sets of identifiers, because Bedrock model IDs follow a different format.

| Model | Claude model ID | Base Bedrock model ID |
|---|---|---|
| Opus 5.5 | `claude-opus-5-5` | `anthropic.claude-opus-5-5` |
| Sonnet 5.5 | `claude-sonnet-5-5` | `anthropic.claude-sonnet-5-5` |
| Fable 5.1 | `claude-fable-5-1` | `anthropic.claude-fable-5-1` |
| Haiku 5.5 | `claude-haiku-5-5` | `anthropic.claude-haiku-5-5` |

The IDs in the middle column are non-dated aliases, meaning that they carry no date suffix. CLAUDE.md requires the non-dated alias in every case and forbids dated IDs, of which `claude-sonnet-4-5-20250929` is its example.

Two further points apply to the Bedrock column. Global endpoints are the recommended choice, and they are selected by prepending `global.`, which gives `global.anthropic.claude-opus-5-5` for Opus 5.5. The listed IDs also belong specifically to Bedrock's Messages-API endpoint. An integration that only goes through InvokeModel, for example `boto3` `invoke_model` or a fine-tuning job, uses the dated form instead, such as `anthropic.claude-haiku-4-5-20251001-v1:0`.

The repository has a slash command for this topic: `/model-check` validates Claude model references. It is one of three commands available in Claude Code and CI, alongside `/notebook-review`, which reviews notebook quality, and `/link-review`, which checks links in changed files.